Marta, a school bus driver, recently had a health check and now has a set of published results in her Elfcare account. She would rather ask questions about them in plain language than read through them line by line, and she wants to know whether an assistant could change anything in her records.

The Elfcare plugin, listed in the Claude marketplace at claude.com/marketplace/plugins/elfcare, fits her case. Its purpose is to let her explore her Elfcare test results. She adds it from the listing with the "Add to Claude" link, connects her Elfcare account, and then asks Claude questions about her published health results.

Two conditions apply to that connection. Access requires her consent, so it depends on her agreeing to it. Access is also read-only, which means that the plugin lets Claude read her published results but gives it no way to edit them.